A dental clinic's booking agent needs open appointment slots, which only the clinic's own Ruby application can look up. The developer has the lookup working and asks how to hand the answer back to the agent.

In Claude Managed Agents this is a custom tool: the agent's request appears as an `agent.custom_tool_use` event, and your code returns the output. Read that event's `evaluated_permission` before anything else. An `ask` has to be confirmed before the tool runs. A `deny` is never run and never answered. Once the lookup has run, the Ruby SDK sends a `user.custom_tool_result` event:

```ruby
client.beta.sessions.events.send_(
  session.id,
  events: [{
    type: "user.custom_tool_result",
    custom_tool_use_id: "sevt_abc123",
    content: [{type: "text", text: "Tuesday 10:30 is open."}]
  }]
)
```

The `custom_tool_use_id` is the `id` of the `agent.custom_tool_use` event being answered, and `content` holds the tool's output as a text block.